# Questions administrators ask about Claude Desktop bootstrap responses

A bootstrap server is an HTTPS endpoint, hosted by your organization, that returns a signed-in user's Claude Desktop configuration as JSON.

**Can the response tell the app which network proxy to use?**
No. `egressProxyUrl` and `egressProxyPacUrl` come from device management or the local configuration file only, because the app may depend on the proxy to reach your endpoint at all.

**What about `deploymentMode` and `disableWslSessions`?**
Both are ignored in a response. The app reads `deploymentMode` from the device only, and `disableWslSessions` from an MDM profile only.

**Can a URL in the response point at the user's own machine?**
It can't. In any URL-valued key, the app ignores `127.0.0.1`, `localhost`, and `[::1]`, whatever the scheme.

**How do organization plugins and skills reach users?**
Either return `allowedPluginMarketplaces` in the response for network delivery, or use the `org-plugins/` directory on the filesystem.

**Is any `200` good enough?**
Only one whose body is a JSON object. The app reports a parse error for a JSON array, an empty body, or HTML served by a load balancer or captive portal. Proxies along the path must leave the response unmodified.

**What does rejecting a token do?**
A `401` or `403` makes the app drop its cached token and prompt the user to sign in again.

**Does a background `401` interrupt the user?**
The running configuration is kept. What follows depends on whether the same sign-in also serves inference. When it does, the app treats the `401` as an ended session and asks for a new sign-in. When it doesn't, the app tries again at the next check and shows no prompt.